The third hop of a Claude Enterprise MCP tunnel request runs from your proxy to the MCP server, and the tunnel's TLS session doesn't cover it. The proxy decrypts each request and forwards it along a route. On an `http://` route, this hop carries the request unencrypted. When your network needs encryption past the proxy, use `https://` routes instead. Those routes need a certificate authority (CA) setting in the proxy settings.